**Claude Data and Claude Motion**

Claude Data is a dashboard of the user's data, and each chart in it shows when its data was last refreshed. It is available on paid plans. Claude Motion makes an animated explainer, chart or product walkthrough that can be downloaded as an MP4 file, and it is in beta on Team and Enterprise plans. Both are artifacts, work products made in a conversation, and on an Enterprise plan an organization Owner chooses which artifact kinds are on.